# Code review: five comments on a `pptxgenjs` script

These comments apply the rules that Anthropic's `pptx` skill (anthropics/skills) gives for the `pptxgenjs` presentation library to a draft deck script.

**Colors.** The draft uses `"#FF0000"` for a heading and `"00000020"` for a faint shadow. Either one corrupts the file, according to the skill. Write `color: "FF0000"` with no `#` and never eight digits. Make the shadow faint with `opacity` (0.0 to 1.0). For a see-through fill or image use `transparency` (0 to 100); each option is silently ignored on the other kind of object.

**Styling options.** `letterSpacing` does nothing and gives no error, and the real option is `charSpacing`. The card's `rectRadius` is set on a `RECTANGLE`, but it works only on `ROUNDED_RECTANGLE`. The gradient fill is not supported, so use a gradient image as the background.

**Bullets.** Remove the typed `•` characters, which render as double bullets, and set `bullet: true` on each item. Add `breakLine: true` to every array item but the last. Replace `lineSpacing`, which opens huge gaps, with `paraSpaceAfter`.

**Icon.** Rendering a `react-icons` icon through `ReactDOMServer.renderToStaticMarkup` and rasterizing with `sharp` is right, provided the size is at least 256px. The data string lacks its required prefix and should read:

```js
addImage({ data: "image/png;base64," + buf.toString("base64") })
```

**Company name.** `pres.company` is `"Harrow & Sons"`, and that field is written unescaped, which leaves `docProps/app.xml` unparseable. Use `&amp;`. The same applies to a `defineSlideMaster()` `title` and its matching `masterName`. Slide text, notes, `author`, `subject`, the deck's `title`, section titles and `objectName` need no change because the library escapes them.